**Q: `--web is off here`. Why?**

Claude Code prints that, or `--web isn't available with`, when `claude mcp add --web` can't use feature-flag fetching, which the `--web` option depends on. The option adds a remote MCP server to your claude.ai account as a connector, and it stops at either message.

What to do depends on the cause. If you switched feature-flag fetching off yourself, switch it on again and rerun the command. If you didn't, for example because you use Claude Code on a third-party provider or through a Claude apps gateway, skip `--web` and add the server to your Claude Code configuration with `claude mcp add --transport http`. The server then lives in your configuration rather than on your claude.ai account.